**Q: What is `compartment_id` on `anthropic_beta_workspace` for, and does it matter which cloud holds my key?**

`compartment_id` is the identifier of the Workspace's encryption compartment, exposed as a read-only attribute by the Anthropic Terraform provider's `anthropic_beta_workspace` data source. Whether you use it depends on the cloud. When you configure an AWS KMS customer-managed encryption key (CMEK) that isn't bound to a user profile, you reference this value in the KMS key-policy condition so that the key is scoped to the compartment. On GCP and Azure, Anthropic enforces the compartment binding automatically, and you do not need to reference the value in your key configuration.